**What a `billing:attribution` access token authenticates as**

The `access_token` issued for a `billing:attribution` connection acts as the app's operator service account, according to how Claude Platform OAuth (beta) separates identity from payment. It runs in the app's default workspace, which the API calls the `connection_token_workspace_id` setting. Requests made with it to `/v1/messages` and `/v1/chat/completions` are billed to the connection's customer. It works only on its documented list of endpoints, and any other endpoint refuses it.